**Kody and the MCP Events extension**

Kody (kody.codes) is listed among the platforms and gateways in the community-maintained MCP Extension Support Matrix, where MCP is the Model Context Protocol. Its entry for the Events extension (`io.modelcontextprotocol/events`) reads "Poll, webhook." Events lets a client subscribe to upstream events and receive them by poll, push or webhook, and an entry naming modes means only those modes are supported. Kody therefore handles poll and webhook delivery but not push. Most listed Events implementations track the draft specification, having predated SEP-3415 reaching Final.